An administrator at a publishing house, Lena, is writing a small script to change an editorial agent that runs on AWS. The URL has a region and an ID for the agent setup, but nothing in it says which workspace she means.

With Claude Platform on AWS, the workspace is named in a request header. A call to the Managed Agents Update Deployment endpoint (beta), which modifies a deployment (a configured instance of an agent), includes this line:

```bash
-H "anthropic-workspace-id: $ANTHROPIC_AWS_WORKSPACE_ID"
```

Lena stores her workspace ID in `ANTHROPIC_AWS_WORKSPACE_ID` and leaves the URL as `https://aws-external-anthropic.$AWS_REGION.api.aws/v1/deployments/$DEPLOYMENT_ID`. The header sits next to the SigV4 signing options, the `x-amz-security-token` header, `anthropic-version: 2026-10-21` and `anthropic-beta: managed-agents-2026-04-01`.